Neighbors paste links to council meeting agendas into a civic engagement app and expect a summary they can check against the original. The developer's first draft downloads each PDF, encodes it and forwards it, three steps that exist only to move a file already on the web.

The Claude API citations feature can take the link itself. A `document` block with a `url` source comes first, followed by a `text` block with the question. Using the Python SDK:

```python
import anthropic

client = anthropic.Anthropic()

response = client.messages.create(
    model="claude-opus-5-6",
    max_tokens=1024,
    messages=[{
        "role": "user",
        "content": [
            {
                "type": "document",
                "source": {
                    "type": "url",
                    "url": "https://example.com/agenda.pdf",
                },
                "citations": {"enabled": True},
            },
            {"type": "text", "text": "Summarize this document."},
        ],
    }],
)
```

Citations in the response give 1-indexed page numbers. An agenda posted as a scan without extractable text can't be cited, because Claude can't cite images.